"Classification with Claude", a Claude Cookbook guide from May 19, 2024, organizes a classification system based on a large language model into four steps. Data preparation readies the training and test data. Prompt engineering designs a template that defines the structure and format of the classification prompts. Implementing retrieval-augmented generation (RAG) adds a vector database that stores embeddings of the training data and retrieves relevant examples. Testing and evaluation measures performance on the test data by comparing predicted categories with expected ones.